While tearing down a trial environment for a property maintenance scheduler, an engineer gets this message from Terraform: `Cannot tell whether the resource exists`. A colleague suggests dropping the agent from Terraform's state file, its record of managed resources, and moving on.

That shortcut is premature. With `platform = "bedrock"` (Claude Managed Agents on Amazon Bedrock), the Anthropic Terraform provider stops a run that reads or deletes a resource with this message in two cases. One is that the AWS account doesn't have Claude Managed Agents in the region set by `aws_region`. The other is that the Amazon Bedrock project named in `workspace_id` doesn't exist. In both cases the resource stays in state.

The engineer checks `aws_region` and `workspace_id` in the provider block, corrects whichever is wrong, and runs the same command again. `terraform state rm` is the right step only if the resource is gone.